**`mcp-proxy` logs and the time on the reload line**

```bash
docker compose logs --since 1h mcp-proxy
```

Run from the deployment directory, this shows recent proxy logs on a Docker Compose host of a Claude Enterprise MCP tunnel. During a change of certificate authority (CA) for a server certificate you supplied, a `TLS certificate reloaded` line there indicates the host has left the old certificate behind. It counts only when its time is later than the moment you copied the new files.